Getting an API-shaped answer out of `claude-opus-5-6` from Python begins with a class rather than a prompt. The developer writes the response body as a Pydantic `BaseModel`, hands that class over as `output_format`, and afterwards reads `parsed_output` from the object that comes back. Together these steps use structured outputs, the Claude API feature for schema-following JSON, and the Anthropic Python SDK method that performs the call is `client.messages.parse`.

```python
from pydantic import BaseModel

client = Anthropic()


class Payload(BaseModel):
    message: str


class APIResponse(BaseModel):
    status: str
    data: Payload


response = client.messages.parse(
    model="claude-opus-5-6",
    max_tokens=1024,
    output_format=APIResponse,
    messages=[
        {"role": "user", "content": "Write an API response: the order was created."}
    ],
)

print(response.parsed_output)
```